Claude Desktop v20.10192.0 was released on 2026-12-29 with Claude Code 2.1.358 bundled. For administrators of SSH hosts, the release listed SSH helper version b1ed95ffed62b0c8bc4407649cafdd5df48a5df8 and two SSH host launcher contracts: 1 for sessions and 2 for plugin commands. An update numbered v20.10192.1 followed on the same date with identical component versions, and the release notes of 20.10192.0 applied to that update as well.